Diagnosing a streamed Claude API response that ended early in a Ruby application starts with one question: had the data stopped arriving, or had the stream been running a long time? If a started stream went quiet, the Anthropic Ruby SDK's no-data limit applies. It is 5 minutes by default, and its name is `stream_idle_timeout`. If data was still flowing, look for an overall limit in the client constructor or the call's `request_options`. That setting is `timeout`, and a value set in either place stops a stream that outlasts it.